An office manager at a youth sports nonprofit has no IT department. Her organization has just been verified as a nonprofit for Claude, and she expects to spend days finding and installing add-ons before anyone gets useful work done.

She doesn't have to install the main one. The Claude for Nonprofits plugin, which holds Anthropic's ready-made skills for nonprofit work, comes installed for every verified nonprofit. Anthropic lays out two steps for using it. First, the organization gives Claude its context, such as where its records live and how it writes. Then staff use the skills, which cover four areas: marketing, hiring, fundraising, and donor relations. For the office manager, the first job is to supply that context, after which colleagues can turn to the skill that fits their task.